A freelance web developer has a client whose booking page lags. Before quoting a price, he needs to know whether this is an afternoon fix or a redesign of the system, and he would rather not spend days building measurement tooling first.

Anthropic's October 6, 2025 article "Optimize code performance quickly" recommends pasting short code snippets into Claude.ai, its free web interface, before setting up complex profiling environments or writing benchmark suites. The goal is to determine quickly whether the issue is algorithmic, structural or configuration-related. The article says that traditional profilers only show where time is spent, while Claude explains why the code is slow and how to fix it. That first analysis helps a developer decide between a quick code change and a comprehensive architectural review, which is the decision his quote depends on.